A DevOps contractor tidied up her copy of the webhook-demo agent from anthropics/claude-quickstarts and swapped its tool list for a server-default toolset. Her next test session hung without finishing.

The agent file `agents/webhook-demo.md` warns about exactly this. Its `tools` list is required and must name this toolset:

```yaml
tools:
  - type: agent_toolset_20260401
```

The agent's tools run in a self-hosted sandbox on the user's own cloud provider, and `agent_toolset_20260401` is the toolset that the SDK runners and `ant beta:worker run` serve from inside that sandbox. A server-default toolset includes tools the runner does not own, so the session stalls waiting on them. She restores the entry above and runs `ant apply .` again from the `webhook-demo` directory to publish the corrected version.